**Reporting a bad input value so the model can retry in MCP**

When a model sends a tool a departure date in the past, a Model Context Protocol (MCP) server explains the problem inside the tool result, giving the model something it can act on in a corrected retry. The `result` looks like this:

```json
{
  "resultType": "complete",
  "content": [
    {
      "type": "text",
      "text": "Invalid departure date: must be in the future. Current date is 08/08/2025."
    }
  ],
  "isError": true
}
```

Wrongly formatted dates, out-of-range values, failed API calls, and business logic errors follow the same route. MCP version 2026-07-28 names these tool execution errors and flags them with `isError: true`.